**Q: Will I have to rewrite my Claude integration to go from `anthropic` 0.x to 1.x in Python? Major versions scare me.**

A rewrite is unlikely. The `anthropic` Python SDK 1.x was deliberately designed as a small step from the final 0.x release. No method was restructured, and you don't have to adopt any new coding pattern.

The work comes from three other places. Long-deprecated parts of the API surface were removed, the HTTP layer switched from `httpx` to `httpx2`, and Python 3.10 became the minimum version. Nearly all of the edits these cause are mechanical, so plan for a cleanup of individual call sites and your dependency pin.